**Q: My understanding is that Claude for Manufacturing handles labor and burden rates differently from API keys, and actually asks for them. Is that correct?**

Yes. In the Claude for Manufacturing plugin, commercial rates are not credentials, and the `onboarding` skill asks about them directly. A rate typed at onboarding's step 10, where rates are confirmed, is shown once in the approval draft and nowhere else in the conversation.

Typing a rate to any other skill works differently. That rate is not used for that run and is not repeated, and the step 10 update is offered instead. Both rules come from "Never repeat what was typed" in the plugin's `shared/secret-config.md`. For example, a burden rate mentioned while running `quote-build` would not price that quote.